The maker of a trivia-night generator wants three things from one rules-and-facts booklet: questions with proof of where each answer came from, cheap repeated use of the booklet, and output locked to a JSON schema. Which of these can be combined?

On the Claude API, the proof comes from citations, which return the passages that support each claim. Citations work alongside other features, among them prompt caching, token counting and batch processing, so reusing the booklet through caching is no problem.

The schema is the part that doesn't fit. Structured outputs hold the response to a strict JSON schema, while a cited answer needs citation blocks interleaved with the text output. Those two shapes conflict, so citations and structured outputs can't be used together. The developer has to choose between schema enforcement and cited answers for that request.